**Q: Putting together the startup script for our Managed Agents worker host. Anything on the filesystem to prepare before launching `EnvironmentWorker`?**

Yes, the working directory. `EnvironmentWorker` is the SDK worker for Claude Managed Agents (beta) self-hosted sandboxes, available in the Python, TypeScript and Go SDKs, and the directory you give it must already exist when the worker starts. In Python it is the `workdir` argument:

```python
await EnvironmentWorker(
    client,
    environment_id=environment_id,
    environment_key=environment_key,
    workdir="/workspace",
    tools=lambda env: [*beta_agent_toolset_20260401(env), get_order_status],
).run()
```

With this configuration, your script has to create `/workspace` first and launch the worker afterward. If you pass a different path, the same rule applies to that path.